**Q: I have a couple of PDF reports I'd like my Claude agent in LlamaIndex to answer questions from. How do I get from a PDF to something searchable?**

Load the PDF, index it, and turn the index into a query engine for RAG. The Claude Cookbook's LlamaIndex ReAct agent tutorial (March 2024) does this in Python, after setting `Settings.llm` to Claude Opus 5.5 and `Settings.embed_model` to a Hugging Face model:

```python
from llama_index.core import SimpleDirectoryReader, VectorStoreIndex

lyft_docs = SimpleDirectoryReader(input_files=["./data/10k/lyft_2021.pdf"]).load_data()
lyft_index = VectorStoreIndex.from_documents(lyft_docs)
lyft_engine = lyft_index.as_query_engine(similarity_top_k=3)
```

The same three steps are repeated for `uber_2021.pdf`. Each document, the Uber and Lyft 2021 10-K SEC filings, gets its own index and its own engine.